A security manager at a city water utility needs more money next year. She fears that honest measurements of her program will look poor, and she is tempted to fill her slides with industry statistics.

Anthropic Cybersecurity Lead Michael Moore advises otherwise in "Seven security projects for defenders to start now," dated December 18, 2026. He tells teams to measure where they stand today, even if they won't like the numbers, and to share the results with leadership and the board. His reason: "Your own baseline is usually the most useful evidence in a budget request." The metrics cover seven projects: observability, estate map, resilience, patching, security review, incident response, and post-quantum cryptography. The manager could, for example, time how long rebuilding a critical service from scratch takes and present that figure to her board.